Claude Opus 4.6 and Claude Sonnet 4.6 offer three controls on Claude Platform: extended thinking, adaptive thinking, and effort. On these two models the first of them, which is thinking type `"enabled"` with a fixed `budget_tokens` budget, is marked deprecated. Claude Mythos Preview has the same three controls. Requests that set `budget_tokens` have a migration path to adaptive thinking and effort, both of which all three models support.